**How to feed retrieved examples into a Claude classification prompt (Python)**

Nothing improves Claude's ticket classification more effectively than examples. When support requests vary widely, though, one prompt may not hold enough of them. The alternative is to keep labeled tickets in a vector database and run a similarity search, which finds the stored tickets most like the incoming one, for every query.

1. Collect a dataset of tickets, each paired with its intent (the category of request).
2. Load the dataset into a vector database.
3. For each new ticket, retrieve the most relevant examples and place them in the prompt.

Below, `find_similar_examples` is a function you write against your own database, and it is not part of the Anthropic SDK.

```python
import anthropic

client = anthropic.Anthropic()

def classify(ticket_contents):
    examples = find_similar_examples(ticket_contents)
    prompt = f"""Classify this support ticket.
Similar labeled tickets: {examples}
Ticket: {ticket_contents}
Return the intent in <intent> tags."""
    return client.messages.create(
        model="claude-haiku-5-5",
        max_tokens=2048,
        output_config={"effort": "low"},
        messages=[{"role": "user", "content": prompt}],
    )
```

This retrieval approach has been shown to lift accuracy from 71 percent to 93 percent, and the classification recipe at https://platform.claude.com/cookbook/capabilities-classification-guide describes it in detail.

Plan for edge cases as well. Claude, here `claude-haiku-5-5`, might misclassify implicit requests, tickets from emotional customers and tickets raising several issues, and your deployment might have cases of its own. Cover each with explicit instructions or examples in the prompt. For implicit requests, supply real customer wording with its underlying intent. "I've been waiting for my package for over two weeks now" asks no question, yet it might be a request for order status. Where intents are particularly nuanced, also state what sets each apart, so Claude can carry the distinction over to other tickets.